`sendChatbotMessage(channelJid, accountId, {...})` is the call that a `meeting.started` event triggers in the webhook example of the Zoom plugin's LLM-powered Team Chat bot use case, in the anthropics/knowledge-work-plugins GitHub repository. Its `body` has two elements. A `message` element announces that the meeting named in `payload.object.topic` has started, and an `actions` element carries a "Join Now" button in `Primary` style with the value `join_${payload.object.id}`.

```javascript
await sendChatbotMessage(channelJid, accountId, {
  body: [
    { type: 'message', text: `Meeting "${payload.object.topic}" has started!` },
    {
      type: 'actions',
      items: [
        { text: 'Join Now', value: `join_${payload.object.id}`, style: 'Primary' }
      ]
    }
  ]
});
```